The Compliance API, when an organization has it turned on, records each certificate authority (CA) added to a Claude Enterprise MCP tunnel. A second record exists on the tunnel's page under **Organization settings > Tunnels** at claude.ai/admin-settings/tunnels, where the added CA is shown. These two records share one delivery path: each of them reaches the organization through Anthropic's content delivery network (CDN).